`accepted` and `rejected` are the two numbers inside each tool's entry under `tool_actions`, the map of tool types in a Claude Code Usage Report record. The first counts tool action proposals that the user accepted, and the second counts those the user rejected. This entry, from the beta Claude API endpoint `GET /v1/organizations/usage_report/claude_code`, shows 25 acceptances and 3 rejections for `edit_tool`:

```json
"edit_tool": {
  "accepted": 25,
  "rejected": 3
}
```